**How do I structure an MCP tool for multi round-trip elicitation?**

*What's the skeleton when I can't `await` the user's reply?*

SEP-2322 (a Model Context Protocol proposal created 2026-02-03) gives this Python-style pseudocode:

```python
def my_tool(request):
  if(request.requestState):
      state = decode(request.requestState)
  if(request.inputResponses):
      additionalInfo = decode(request.inputResponses)

  do_work(state, additionalInfo)
  if(more_info_needed):
    return IncompleteResponse();
  else
    do_more_work()
    return tool_result
```

The tool takes the request. If `request.requestState`, the state passed back through the client, is present, the tool decodes it into `state`. If `request.inputResponses`, the client's answers, is present, that becomes `additionalInfo`. After `do_work(state, additionalInfo)`, the tool returns `IncompleteResponse()` when it needs more information. Otherwise it does the remaining work and returns the tool result. Servers are required to validate `requestState`, since clients could modify it.